**In Go, `WorkflowRunID` on my thread-created event is an empty string. Did the SDK lose the value?**

No. An empty string is how the Go SDK represents `null` here, and it means that the thread doesn't belong to a workflow run. In Claude Managed Agents (beta), `session.thread_created` marks a new multiagent thread and includes `workflow_run_id`, which holds the run's ID for a workflow run's thread and `null` for any other thread.

| Language | Field | Value for a thread outside a workflow run |
| --- | --- | --- |
| Go | `WorkflowRunID` | `""` |
| Python | `workflow_run_id` | `None` |
| Ruby | `workflow_run_id` | `nil` |
| Java | `workflowRunId` | `Optional.empty()` |

C# also names the field `WorkflowRunID`, and PHP names it `workflowRunID`.